Interactive connectors are Claude connectors through which partners can embed their apps directly in Claude. Anthropic announced this upgrade in its article "More ways to work with Claude: Sheets, Whiteboards, and Interactive Connectors," saying the embedding was available starting that day. A user can work in Adobe, Atlassian and other apps from within Claude without switching tabs.